# Recipe: counting API keys per workspace with curl and a short Python helper

This recipe uses the Claude Admin API with an Admin API key (`sk-ant-admin...`) stored in `ANTHROPIC_API_KEY`.

**Step 1: fetch the keys.** Raw curl calls must state `anthropic-version` on each request, next to the credential.

```bash
curl https://api.anthropic.com/v1/organizations/api_keys \
  -H "x-api-key: $ANTHROPIC_API_KEY" \
  -H "anthropic-version: 2026-10-21"
```

To narrow the list to one workspace, append `?workspace_id=` and the workspace's ID. That filter kept its name on `2026-10-21`, as did the `group_type` query parameter for rate limits, although response fields with those names were removed.

**Step 2: bucket each key object.** On `2026-10-21` a key describes its reach in `scope`, whether it came from list, retrieve or update.

```python
from collections import Counter

def bucket(key):
    scope = key["scope"]
    if scope.get("type") == "organization":
        return "all workspaces"
    return scope["workspace_id"]

def tally(keys):
    return Counter(bucket(k) for k in keys)
```

The first branch matters. An all-workspaces key appears as `scope: {"type": "organization"}` and has no `workspace_id`, so indexing it directly would fail.

**Step 3: read the totals.** Keys in the Default Workspace show up under that workspace's real ID, like those of any other workspace.

**Why the version header affects the answer.** With `anthropic-version: 2023-06-01`, each key has a top-level `workspace_id`, and it is `null` for Default Workspace keys and for all-workspaces keys alike. A count based on that field merges the two kinds into one bucket, while `scope` on `2026-10-21` separates them.